In `/math-proof:siege`, a skill of the math-proof plugin in Anthropic's claude-plugins-official repository, a plan step that comes back from a stalled raised goal to a goal already proved composes almost no new work. Queries are the questions that the judge sends to worker sub-agents, and in this step the judge writes none except any verify queries (step-by-step checks of a written proof) that the audit rule still requires for the goal it returns to. The brief sums this up as "one audit wave, then conclude".